**Testing a SQL-blocking `PreToolUse` hook on a Claude Code subagent**

A `PreToolUse` hook that screens a Claude Code subagent's Bash commands for SQL write keywords can be tested by asking the subagent to run an `UPDATE` statement. Three things should follow: the script exits with code 2, Claude Code blocks the command, and the subagent sees the script's stderr message. The part of the script that produces this result, where `COMMAND` holds the Bash command from the hook input, is:

```bash
if echo "$COMMAND" | grep -iE '\b(INSERT|UPDATE|DELETE|DROP|CREATE|ALTER|TRUNCATE)\b' > /dev/null; then
  echo "Blocked: Only SELECT queries are allowed" >&2
  exit 2
fi
```